In `cma-values.yaml`, `egress.mode` decides which addresses a sandbox of self-hosted Claude Managed Agents on Kubernetes can reach. Of `closed`, `gateway` and `publicInternet`, pick the narrowest one in which the agents' commands still work, because a prompt injection can make an agent send data to any reachable address. The setting governs only traffic from the sandbox itself. Your server makes the model calls and connects to MCP servers, so those work in all three modes, and an agent can still send data through them.